**Using a connected AWS role in more Slack channels with Claude Tag**

Suppose an AWS role already works for Claude in one Slack channel and a second channel needs it too. The way to extend it is to take the existing access bundle that contains the role's connection and apply it to the new place, because Claude uses a role in the channels where its bundle applies. An admin who instead tries connecting the role a second time runs into Claude Tag's message "This role is already connected in the bundle".